One cent per search is the effective usage rate when Claude looks something up on the web through the Claude API, because the listed price is $10 USD for every 1,000 searches. A budget needs a second line as well: search-generated content incurs standard token costs, separately from the per-search charge. This two-part price, searches plus tokens, is how the web search tool is billed on the Claude API.